A security engineer is setting up a request in an API testing tool to read one group from her company's Anthropic organization. The tool asks how credentials should be sent, and she is unsure which header to pick.

The reference example for Get RBAC Group, the Claude API endpoint that retrieves an RBAC Group by ID, sends the API key as a bearer token. The header name is `Authorization`, and its value is the word `Bearer`, a space and the key:

```bash
curl https://api.anthropic.com/v1/organizations/rbac_groups/$RBAC_GROUP_ID \
    -H 'anthropic-version: 2026-10-21' \
    -H "Authorization: Bearer $ANTHROPIC_API_KEY"
```

In her tool she can reproduce this by adding an `Authorization` header and putting the key where `$ANTHROPIC_API_KEY` appears. The RBAC Groups API serves Claude Enterprise organizations only, so her company needs to be one.